**Q: Am I right that in anthropic-sdk-ruby a product rename never touches environment variable names, and that too many comments can get flagged in review?**

Both points are right. The repository's CLAUDE.md says product names in prose follow the public docs, while identifiers, env vars and error strings never change for a rebrand. It wants comments and YARD documentation in moderation: worth writing for the non-obvious, such as an invariant, a wire-format reason or the admission rule for a lookup table, but not to restate what code does or narrate its history. Over-documenting the obvious is its own review finding. Param docs read "Defaults to `ENV["…"]`, otherwise …" and skip internal mechanics.